A DOCA-linked binary can be run straight on the hardware, without a container or a kubelet. One place to do so is an x86 host that has a BlueField NIC over PCIe; the other is BlueField Arm, bare-metal. Both cases are handled by the same skill in the Claude marketplace's NVIDIA DOCA plugin, which is called doca-bare-metal-deployment.